**I'm reviewing an agent config for Claude Managed Agents before it ships. Are there fields that make each token pricier than the model's listed rate?**

Check two fields under `model`.

The first is `model.speed`. A value of `"fast"` puts the agent's sessions on fast mode premium pricing.

The second is `model.inference_geo`. Pinning it to `"us"` applies the data residency multiplier, so tokens consumed by sessions running that agent are billed at 1.1x the standard rates. That is the multiplier the Messages API uses for US-only inference. With Claude Opus 5.6, whose output tokens list at $20 USD per million, the pin alone makes them $22 USD per million.

Both adjustments concern token pricing. Session runtime is a separate line item at $0.08 USD per session-hour.